A video engineer wants two small classes in his C++ app: one to receive sign-in events from Zoom and one to handle raw video data. He needs the right parent class and includes for each.

The Zoom plugin, in Anthropic's knowledge-work-plugins repository, provides header templates for the Zoom Windows SDK. The auth event listener derives from `IAuthServiceEvent`, and the renderer delegate derives from `IZoomSDKRendererDelegate`. Both begin with `<windows.h>` and `<cstdint>` and both use `using namespace ZOOM_SDK_NAMESPACE;`. The delegate also needs `<zoom_sdk_raw_data_def.h>`, which holds the full definition of `YUVRawDataI420`.

```cpp
// AuthServiceEventListener.h
#pragma once
#include <windows.h>
#include <cstdint>
#include <auth_service_interface.h>
#include <iostream>

using namespace ZOOM_SDK_NAMESPACE;

class AuthServiceEventListener : public IAuthServiceEvent {
public:
    // ... methods ...
};
```

```cpp
// ZoomSDKRendererDelegate.h
#pragma once
#include <windows.h>
#include <cstdint>
#include <rawdata/rawdata_renderer_interface.h>
#include <zoom_sdk_raw_data_def.h>
#include <fstream>
#include <iostream>

using namespace ZOOM_SDK_NAMESPACE;

class ZoomSDKRendererDelegate : public IZoomSDKRendererDelegate {
public:
    // ... methods ...
};
```